`data/results.csv` is the file of Promptfoo results checked in with the Claude Cookbook guide "Summarization with Claude" (published August 7, 2024). Promptfoo is an open source toolkit for evaluating language models, and the guide uses it to score summaries of legal documents. The Python analysis begins by reading the file into a pandas DataFrame:

```python
import pandas as pd

df = pd.read_csv("data/results.csv")
```

The contents come from a recorded run of two older models, Claude 3.5 Sonnet and Claude 3 Haiku, so the figures describe those two models only.